**`budget_tokens` range on pre-4.6 Claude models**

`budget_tokens` sets the thinking budget when extended thinking is switched on with `"type": "enabled"`, the form used by Claude models that predate Opus 4.6 and Sonnet 4.6. The Messages API places two bounds on the number: the minimum is 1024, and it must stay strictly below the request's `max_tokens`. In the fragment below, 1024 meets the floor and is under 16000.

```json
"max_tokens": 16000,
"thinking": {"type": "enabled", "budget_tokens": 1024}
```